**Q: Which Zoom Video SDK Linux classes deal with broadcasts and with streams coming in?**

Five classes make up the "Streaming" category in the Linux API reference of the Zoom plugin for Claude. `IZoomVideoSDKIncomingLiveStreamHelper` is the one for an incoming live stream. The other four concern broadcast streaming: `IZoomVideoSDKBroadcastStreamingController` is the broadcast controller, `IZoomVideoSDKBroadcastStreamingViewer` is the broadcast viewer, and there is one callback class per medium. Those are `IZoomVideoSDKBroadcastStreamingAudioCallback` for broadcast audio and `IZoomVideoSDKBroadcastStreamingVideoCallback` for broadcast video. RTMP live streaming is listed separately, among the helpers, as `IZoomVideoSDKLiveStreamHelper`.